# Design note: tool search for two Claude Messages API services

**Background.** Our team runs two services. We evaluated the tool search tool, with which Claude searches a tool catalog and loads only the definitions it needs.

**Service A: invoice formatter.** It has three tools and uses all three on every request. Standard tool calling is the better fit when there are fewer than 10 tools, when every tool is used in every request, or when definitions total less than 100 tokens. This service matches the first two cases, so it keeps standard tool calling.

**Service B: nightly ticket triage.** It has 40 tools, well past the 10-tool mark at which tool search is recommended. The job runs through the Message Batches API, which accepts the tool search tool, so we adopt it. A later move to Managed Agents would require a redesign, because tool search is not available there.

**Search behavior.** One search yields as many as 5 matching tools by default. The `limit` value belongs to Claude's search input, and Claude may set it to an integer anywhere from 1 to 10,000.

**Usage dashboard.** We won't add a tool search counter fed by `usage.server_tool_use`, since that object has no such field and the tool isn't metered separately. Loaded definitions will show up in our input token figures.

**Data handling, for the record.** Tool search is a server-side tool that Anthropic runs. Each call searches the request's tool definitions in memory, and nothing is kept after the response. It is eligible for zero data retention (restrictions apply to Covered Models) and is not HIPAA eligible.